**Q: Reviewing the IAM role for the Claude Office add-in's Bedrock setup. Am I right that the audience check is what keeps other tokens from assuming it?**

Yes. The `ClaudeBedrockAccess` role created by the claude-for-msft-365-install setup wizard allows `sts:AssumeRoleWithWebIdentity` for the Entra OIDC provider, with a `StringEquals` condition on `<issuer>:aud`. That `aud` (audience) condition is the security boundary: only tokens Azure minted for the Claude add-in can assume the role.

```bash
aws iam create-role --role-name ClaudeBedrockAccess \
  --assume-role-policy-document '{
    "Version": "2012-10-17",
    "Statement": [{
      "Effect": "Allow",
      "Principal": {"Federated": "'"${PROVIDER_ARN}"'"},
      "Action": "sts:AssumeRoleWithWebIdentity",
      "Condition": {
        "StringEquals": {"'"${ISSUER}"':aud": "'"${CLAUDE_APP_ID}"'"}
      }
    }]
  }'
```

Here `PROVIDER_ARN` is the OIDC provider's ARN, `ISSUER` is `login.microsoftonline.com/${TENANT_ID}/v2.0`, and `CLAUDE_APP_ID` is the client ID of the app the add-in signs in as.